**My report counts attestation renewals by matching `action == "renewed"` in the Compliance API feed, since `changed` always means a new status. That's right, isn't it?**

Not quite, and the report may undercount. In the `org_security_control_attestation_updated` activity, `renewed` does mean that an administrator saved the security control attestation again with the same status. However, that same kind of save can be recorded as `changed` instead. The `changed` action means the administrator replaced the attestation, which may be with a different status or with the same one. To tell them apart, compare `status` with `previous_status`: if they're equal on a `changed` activity, the status stayed the same, just as with `renewed`. Count both cases to capture every same-status save.